**Q: My eval runner for a Claude API app just marks a case failed when it gets a 429. Rate limits are rare, so does that really matter?**

It matters, because those failures are not evenly spread. A 429 or 529 is a transient API error that says nothing about the model's ability. If the runner leaves it unretried, it appears as a spurious failure, and whichever prompt or model variant happened to run during a busy period looks worse than it is. The same effect can make one time of day look worse than another.

Retry these errors with jittered backoff, meaning a wait between attempts with some randomness added, and cap the number of attempts. An attempt that still has no scorable output after the cap belongs in an `errors.jsonl` sidecar file, outside the scored results.